Direct querying, schema exploration and end-to-end iteration on an analysis depend on one condition: the user has connected a data warehouse. That warehouse can be Snowflake, Databricks, BigQuery or any other SQL-compatible database. These connected capabilities are described in the Claude plugin marketplace listing for Data, the plugin that turns Claude into a data analyst collaborator.